**Reclassification after changes to input**

Classification of a Claude offering as promptable (open-ended instructions and output) or non-promptable (either or both reliably limited) has to be repeated before you change what end customers, your own customers, can enter. On Claude Platform these changes call for it:

* Adding a chat box
* Adding a custom instructions field
* Adding an API
* Accepting a new kind of content, such as links or file uploads

The new classification comes first, and the change follows.